A developer debugging one failing job in Claude Managed Agents may want the usual agent with a narrower tool list, without affecting anyone else's sessions. Session creation allows this for the tools and for four other settings: the model, the system prompt, the MCP servers and the skills (`tools`, `model`, `system`, `mcp_servers`, `skills`). Naming a version is optional, and only the session being created sees the difference. The value to pass as `agent` is `{type: "agent_with_overrides", id, version?, ...}`.